Setting up a Google Ads experiment, or making sense of one, involves the test split, the decision threshold, guardrails and conversion lag. These four items are covered by a skill that handles both experiment design and experiment interpretation. It is `google-ads-experiments`, found in the Google Ads Optimizer plugin that Automations.app lists in the Claude marketplace.